**Writing a teardown runbook for our EFS storage. Is "delete the stack, then empty the bucket" complete?**

One step is missing. The bucket policy of a customer-held S3 bucket for Enterprise Frontier Safeguards (EFS) contains `NobodyHardDeletesSlabVersions`, which blocks permanent deletion of versions under `slab/` and `safeguards-data/slab/`. The owner has to remove that statement before the bucket can be emptied.

Deleting the CloudFormation stack does not do this for you. The policy resource is declared as follows, and it stays after the stack is gone:

```yaml
RetentionBucketPolicy:
  Type: AWS::S3::BucketPolicy
  DeletionPolicy: RetainExceptOnCreate
  UpdateReplacePolicy: Retain
```

The bucket, its lifecycle rules and the KMS key also stay, and retained data remains until you delete it. Read "Stop using your bucket" in Anthropic's documentation before you delete the stack.